Shrinking a project timeline by 3x does not mean dropping every process, since some steps, compliance-related ones for instance, are there for important reasons. For those, the suggestion from DoorDash was to ask the team how it could use agents to automate or speed up the work. Elsewhere process can be streamlined or rethought, with designers working straight in prototypes and code. This was the approach Andy Fang, DoorDash's co-founder, laid out on "Office Hours with Boris Cherny."